**Reusable skill logic that runs in a single command**

One command, no install step beforehand and no manifest file alongside: that is how an agent can run reusable logic in an Agent Skill. The arrangement works when the code states the packages it needs within its own source, so the dependencies travel with it. Such a file is known as a self-contained script, and the author bundles it in the skill's `scripts/` directory. A Deno version, for example, names its package in the import line:

```typescript
import * as cheerio from "npm:cheerio@1.0.0";
```

```bash
deno run scripts/extract.ts
```